Only one connector appears in the Statement Auditor managed-agent template from Anthropic's anthropics/financial-services repository: `nav`, which is read-only. The tier that holds it works with the `Read`, `Grep`, `Glob` and `Agent` tools and is kept away from untrusted documents, the generated LP (limited partner) statements that the agent audits. That tier is `reconciler` / Orchestrator, while the template's other tiers, `statement-reader` and `flagger`, have no connectors.